**Anthropic's outbound IP addresses and Cowork monitoring**

Anthropic's outbound IP addresses matter to Team and Enterprise organizations that collect OpenTelemetry events from Cowork sessions running in the cloud, since those events come from Anthropic's servers. If a firewall in front of the organization's collector filters requests by IP address, it has to allow all of these addresses.